Claude Mythos 5.2 (`claude-mythos-5-2`) is restricted: only organizations verified through Anthropic's verification programs, such as the Cyber Verification Program, can use it. Claude Fable 5.2 (`claude-fable-5-2`), launched with it on November 9, 2026, is available on the Claude API, Amazon Bedrock (`bedrock-runtime`), Claude Platform on AWS, Claude Models on Google Cloud (Anthropic managed), Claude Models on Google Cloud (Google managed), and Claude in Microsoft Foundry.